**Q: I expected Claude Desktop to discover the models automatically once users authenticate with gcloud. Doesn't it always do that?**

Not with gcloud sign-in. When Claude Desktop on 3P (Claude Desktop configured for third-party inference) connects to Claude Models on Google Cloud (Anthropic managed), who supplies the model list depends on the authentication method. Claude Desktop finds the models itself only with the helper script method, in which your organization's own tooling gets Google access tokens.

With the other three methods, the administrator lists the models. Those methods are in-app Google sign-in, gcloud sign-in, and a distributed Google credentials file. Since your users authenticate through the gcloud CLI, listing the models is part of your setup work.